`inline-tools-2026-09-15` is a beta of the Claude Messages API that widens what the `tool` field of a `tool_addition` block, the mid-conversation directive that makes a tool available, can hold. Beyond a reference to something declared in `tools`, it may reference a tool defined earlier in `messages`, or be a `tool_definition` object whose `definition` is an inline tool of any kind that `tools` accepts. An inline `mcp_toolset` definition additionally requires `mcp-client-2026-09-15` or a later MCP beta.

```json
{
  "type": "tool_addition",
  "tool": {
    "type": "tool_definition",
    "definition": {
      "name": "get_weather",
      "input_schema": {
        "type": "object",
        "properties": {"city": {"type": "string"}},
        "required": ["city"]
      }
    }
  }
}
```